Does the project score on at least one axis, have strong justification, and align with the user's values? Those three checks follow a rating of Low, Medium or High on each of a project's two evaluation axes, where every rating cites specific reasons, comparable projects or benchmarks, and key papers from PubMed. The project is also placed on a two-axis plot alongside reference projects that give it context. In Anthropic's bio-research plugin, the Optimization Function Selection skill specifies this self-assessment for its Impact Assessment Document.